**I've been using Claude Code for a while and assumed a loop is a loop, just one way of doing it. Am I wrong about that?**

You are, according to Anthropic's webinar "Startup Builds: Getting Started with Loops," which says that Claude Code has four loop patterns. The session, led by Mark Nowicki of Anthropic's Applied AI team, runs through the four types to show how each one works and what each is used for. It also addresses the choice among them, which Anthropic's description puts as "which one to reach for based on the job in front of you." The pattern to pick therefore depends on the task at hand.